Reading a transcript of her desktop agent, Hannah finds her VNC server's host name in the conversation. A connection error had escaped from her click handler uncaught.

That is how errors travel in the beta computer toolset (`computer_toolset_20260801`) of the Anthropic TypeScript SDK. When a tool throws `ToolError`, exported by `@anthropic-ai/sdk/helpers/beta/toolsets`, or any other exception, the model reads the text unredacted and the run carries on. An exception's message can contain screen content, a host name or a session token. Her `BetaAbstractComputerToolset20260801` subclass should therefore keep error text to fixed phrases, for example by catching the backend's failure and throwing `ToolError` with wording like "Click failed."

One error type behaves differently. `ToolsetUsageError` signals a mistake in her own code or options, and it propagates and stops the run.